"Tasks to try with Claude Tag in your workspace" is a catalog on Claude Academy. It lists tasks to try handing to Claude Tag once Claude Tag is in a workspace. Every entry gives two things: the prompt that starts the task and what comes back. The catalog belongs to the Academy's material on building a human-agent team with Claude Tag.